After a fender-bender, a delivery driver gets a letter saying the insurer has found a question about whether he is covered but is still looking into the claim. He reads it twice and cannot tell if he has just been turned down.

That kind of notice is a reservation of rights letter. The sample Acme Insurance claims manual, a fictional insurer's document in Anthropic's claude-cookbooks repository, describes it in Template ROR-01. The letter tells the insured that a question about coverage has been identified and names the issue. It then states: "We will continue to investigate and defend as appropriate, but we reserve the right to deny coverage, withdraw from defense, or seek reimbursement if it is determined that coverage does not apply." Those three options depend on a later finding of no coverage. The template closes with "This letter is not a denial."